**`agent_id` or `agent` when creating a session?**

*The environment argument is `environment_id`, so I wrote `agent_id` to match. Did I guess right for Claude Managed Agents in Python?*

The two names aren't symmetrical. The agent goes in `agent`, and the environment goes in `environment_id`, although both receive an ID. A session in Claude Managed Agents (beta) is a running agent instance inside an environment, so it references both. Assuming `client` is an `Anthropic()` client and `agent` and `environment` are the objects returned when you created them:

```python
session = client.beta.sessions.create(
    agent=agent.id,
    environment_id=environment.id,
    title="Quickstart session",
)

print(f"Session ID: {session.id}")
```

Later calls that send or stream events take `session.id`.